**Two tools named `wait`, different types. Allowed?** My page-scraping agent has a custom `wait` tool that pauses for a page load. I'm adding async tools on the Claude Messages API and hoped the `type` field would keep the two apart.

It won't. `tools` can't hold both a custom tool named `wait` and the async-tools wait tool, whose name is fixed. Keeping only yours doesn't work either: a custom `wait` doesn't count as the wait tool, which a request needs once `messages` contains a running or late result.

Rename your tool, for example to `pause_for_page_load`, and declare the real one beside it:

```json
{ "type": "wait_20261101", "name": "wait" }
```

Make the change from a conversation's first request, since changing `tools` later invalidates the prompt cache. Async tools need Claude Opus 4.8 or newer.